# Privileges on the MCP Contributor Ladder

SEP-2148, the MCP Contributor Ladder, is a Final process proposal for the Model Context Protocol (MCP) project, created on 2026-01-15. It grants access in stages, so each role holds more authority over repositories and decisions than the one below it.

At the base is the **Contributor**, meaning anyone who has contributed to MCP in any form. No formal requirements apply. Opening an issue or discussion counts, as does submitting a pull request (PR), improving documentation, taking part in working group discussions, or helping another community member.

A **Member** is an established contributor and joins the GitHub organization with triage rights. Members can be assigned to issues and PRs, can use shortcut approval or review commands on PRs such as `/lgtm`, and can create PRs in restricted repositories. They appear in the community membership roster and are eligible to become a Working Group Lead or Interest Group Facilitator.

Merge rights first appear with the **Maintainer**, a trusted steward with operational responsibility for specific areas. Those rights cover the areas the Maintainer owns. A Maintainer can also sponsor new Maintainers, join roadmap and prioritization discussions, and participate in releases, and is listed in `MAINTAINERS.md`.

Project-wide authority belongs to the **Core Maintainer**. This role gives final approval on breaking changes and major spec revisions, votes on SEPs (Specification Enhancement Proposals), and approves Maintainers. It carries governance voting rights, with an expectation of governance participation, and administrative rights to all MCP GitHub repositories. Holders are listed in `MAINTAINERS.md` as Core Maintainer.